`WithRawResponse` became supported in the Foundry client with version 0.4.0 of `Anthropic.Foundry`, the Foundry package of the Anthropic C# SDK. That release came out on 2026-01-14, and `WithRawResponse` support was the one feature it listed. It followed version 0.3.0, which had been released on 2026-01-06.